A tax-free hobby project turned startup answers trivia and research questions with Claude. Its founder writes a small predictor that sends simple questions to a cheaper model and tough ones to the big model, then tries it on the 200 trickiest questions in the logs. Cost goes up slightly, and the idea looks dead.

This design is a difficulty router, and the trial could not have shown a saving. On a hard subset everything routes to the big model, so the routing overhead is paid for nothing. A router's savings exist only on the full traffic distribution, where easy requests appear in their real proportion.

The founder should price the router on a sample that represents all traffic. Even a favorable calculation there stays paper-only until the predictor itself is tested on whether it sorts questions correctly.